Noor manages a small team's infrastructure code and doesn't want Claude Code restarting work on its own after her claude.ai usage limit resets. She has been pressing `Esc` at every countdown and wants a lasting fix.

The behavior is automatic continue, on by default in Claude Code v2.1.234 or later for interactive sessions with a claude.ai subscription. She can turn off **Continue automatically at usage limit** in `/config`, or set this in her user settings:

```json
{
  "autoContinueAtUsageLimit": false
}
```

A third way is a single command, which also works with `-p`:

```text
/config autoContinueAtUsageLimit=false
```

That `key=value` form works in one direction only. It can't turn the setting back on, because the setting grants unattended execution.